**Keeping an idle conversation from being summarized**

Someone steps away from a long Claude Code conversation and comes back to find its history replaced by a summary. Claude Code can compact a conversation this way when it is long, sits idle and uses the one-hour prompt cache TTL (cache lifetime). A user who prefers to prevent compaction during idle time needs Claude Code v2.1.290 or later, where the behavior is switched off by giving `idleCompaction` the value `false`.